**Q: Which parts of an `ant` CLI admin sign-in stay inside my terminal, and which leak out? I keep several shells open while I work.**

The environment changes stay local. `unset ANTHROPIC_API_KEY` and `export ANTHROPIC_AUTH_TOKEN=...` touch only the shell where you typed them.

The profile change reaches further. Running `ant auth login --profile admin --admin` makes `admin` the CLI's active profile, and your other shells use that profile as well. Any client in them that relies on the active profile, the `ant` CLI included, can run with `org:admin` rights over your Claude Console organization. That lasts until you switch back to your earlier profile, for example:

```bash
ant profile activate default
```

Closing the admin shell undoes the two variables, so treat the profile switch as a separate cleanup step.